**The 17 members of `computer_toolset_20260801`**

`computer_toolset_20260801`, the computer use toolset on the Claude API, gives Claude 17 member tools, each one a desktop action that your application runs. A single entry in `tools` declares them:

```json
{"type": "computer_toolset_20260801"}
```

The members are `screenshot`, `zoom`, `left_click`, `right_click`, `middle_click`, `double_click`, `triple_click`, `left_click_drag`, `mouse_move`, `left_mouse_down`, `left_mouse_up`, `cursor_position`, `scroll`, `type`, `key`, `hold_key`, and `wait`.